**How do I see which files changed without leaving Claude Code? I'm not using fullscreen mode.**

Run `/diff`. In Claude Code's classic renderer, that command opens the diff dialog, a bordered block that appears above the prompt. It lists each changed file along with the number of lines added and removed, and you close it once you've finished reading.

The changes are compared against `HEAD`, with one exception. If you picked a different comparison for this repository in the diff panel (the version of `/diff` that opens beside the conversation in fullscreen rendering), the dialog uses whatever you chose there last. When the list doesn't look like a plain comparison with `HEAD`, that earlier choice is the thing to check.